For copyright reasons, the student-facing wording of a lesson that a teacher brings for differentiation is not to be copied word for word into the new tiered materials. Claude is instructed to "rewrite as original content." This instruction, labeled "Copyright," belongs to the English language arts reference file `references/ela.md` of the `k12-lesson-differentiation` skill, which Anthropic publishes in the GitHub repository anthropics/k12-teacher-skills.